**`POST /v1/user_profiles/{id}/unlink`: the `400` and `404` refusals**

`POST /v1/user_profiles/{id}/unlink` ends every connection of an app on a user profile in Linked billing (Claude Platform OAuth, a Beta Service). It returns `400` if `oauth_app_id` is absent or isn't in the form of a client ID. It returns `404` if the profile doesn't exist or the beta header is missing. The status check, `GET /v1/user_profiles/{id}`, reports a missing beta header as `400` instead.

```bash
curl https://api.anthropic.com/v1/user_profiles/uprof_01HV9Z/unlink \
  -H "authorization: Bearer $ANTHROPIC_AUTH_TOKEN" \
  -H "anthropic-version: 2026-10-21" \
  -H "anthropic-beta: user-profiles-search-2026-08-30" \
  -H "content-type: application/json" \
  -d '{"oauth_app_id": "clid_01ABcDeFgHiJkLmNoPqRsTuV"}'
```

`ANTHROPIC_AUTH_TOKEN` holds the operator service account's access token.